**Our audit export shows two "accepted" records for the same library submission. Is the Compliance API sending duplicates?**

That pattern is expected when publishing finishes after the acceptance. Each `org_library_submission_resolved` activity from `GET /v1/compliance/activities` has a boolean `publish_completed`, which says whether publication into the organization library had completed at the time the record was written. If publication completed together with the acceptance, you get a single accepted record with `true`. Otherwise the record has `false`, and its `published_plugin_version_id` (the published version) is empty. Should publication complete later, a second accepted record follows with the same `library_submission_id` and `publish_completed` set to `true`. Deduplicating on the submission ID alone could discard the record that confirms publication.